A value of 25 μg copied from a spreadsheet could arrive in Claude Desktop as 25 mg when the μ symbol changed during the paste. On 2026-12-29, version v20.10192.0 made such changes rarer for text pasted from Excel, Word, PowerPoint, and web pages. Because certain pastes could still alter symbols after that release, checking units and doses remained necessary.